**Q: My understanding is that Claude's Customer Support plugin looks things up in just one place, the knowledge base. Is that right?**

No, its research is broader than that. The Customer Support plugin for Claude researches customer questions across multiple sources. The command for this is `/research`, which looks up answers across the tools that the user has connected. A knowledge base is only one of the tools that the plugin's marketplace listing suggests connecting; the others are a support platform, a CRM (customer relationship management system) and a project tracker.